A partial email configuration can stop a self-hosted Claude Managed Agents server from starting. Setting only `mail.port`, for example, has this effect, as does any other `mail` setting given without the required ones. The password is the one exception that doesn't trigger the rule. Because the server supplies no default for the SMTP host, the sender or the recipient list, you have to provide all three: `mail.host`, `mail.from` and `mail.recipients`.